# Equipping a session: files, memory, secrets and the web in Claude Managed Agents

Claude Managed Agents (beta) gives every session a container as its workspace, where the agent's tools execute. Material reaches the agent through four channels, and each is configured differently.

**Files and code.** Uploaded files and attached repositories arrive as *resources*.

**Knowledge from earlier sessions.** A *memory store* holds persistent memory across sessions. It is also a resource, attached to the session with the type `memory_store`. Memory stores provide preconditions, versions and redaction. Their endpoints use the beta header `agent-memory-2026-07-22`, while attaching a store is a session call and uses `managed-agents-2026-04-01`. The SDK sets each header automatically, and a memory store request that carries both returns a 400. When tools run on your own infrastructure in a self-hosted sandbox, the SDK worker syncs a local copy of the store.

**Secrets.** MCP authentication and the API keys that CLIs or SDKs need are stored in *Vaults*. A vault credential has one of three types: `mcp_oauth`, `static_bearer` or `environment_variable`.

**The web.** The tools `web_search` and `web_fetch` take their settings from the toolset's `configs` entry:

| Setting | Effect |
|---|---|
| `enabled` | Turns the tool on or off |
| `allowed_domains`, `blocked_domains` | Restrict which sites can be reached |
| `user_location` | Localizes search |
| `max_content_tokens` | Caps fetched content |

The environment can narrow web access further. Under `limited` networking, the environment's `allowed_hosts` applies to both web tools in addition to the toolset settings.